An editor who lays out research reports sees a long list of chart files coming her way and asks why so many are being made and whether she is supposed to pick the best few.

The initiating-coverage skill in Anthropic's anthropics/financial-services repository sets the count in Task 4 (Chart Generation): 25 required charts and 10 optional ones. The large number follows from the next step. Task 5, Report Assembly, embeds all the charts created throughout the report, so every chart produced ends up in the document. The skill states that the report requires dense visual content, at 1 chart every 200-300 words, and for that reason Task 4 tells Claude to create comprehensive chart coverage. All 25 required charts are to be made, and each has a specific purpose in Task 5.